A `Transcript.Response` entry represents each server tool call (web search, web fetch or code execution on Anthropic's infrastructure) as an empty text segment in Claude for Foundation Models, a beta Swift package. Passing a segment to the entry's `claudeServerToolActivity(for:)` returns a `ClaudeServerToolActivity` for such a call and `nil` for any other segment. Matching the activity's `content` against `.webSearch` exposes the `query`.

```swift
for case .response(let entry) in session.transcript {
  for segment in entry.segments {
    if let activity = entry.claudeServerToolActivity(for: segment) {
      if case .webSearch(let search) = activity.content { print("Searched for \(search.query)") }
    } else if case .text(let text) = segment {
      print(text.content)
    }
  }
}
```